A paralegal at a publishing house is preparing a file on a novel that resembles one of the house's titles. She wonders whether the comparison works the same way in every federal court. According to the infringement-triage skill in the ip-legal plugin of anthropics/claude-for-legal, the test for substantial similarity in copyright varies by circuit. The Second Circuit uses the ordinary-observer test. The Ninth Circuit uses the extrinsic / intrinsic test under *Krofft* and *Swirsky*. The Fourth, Seventh and Eleventh Circuits have their own variations. The skill tells Claude to apply the relevant circuit's test and to flag which one applies. Its intake asks for the country, circuit or court before any factors are walked, so the paralegal should have the likely jurisdiction ready. The memo she gets back is a triage for the supervising attorney's review.